A `401` error from a Cloud Storage command is expected when Claude runs `gsutil` against a host that appears in the **Allowed hosts** of a Google Cloud connection in Claude Tag's federated agent access. This is one of the unsupported tools on cloud connections under current behavior, which may change. The tool that Claude should use in its place is `gcloud storage`.